**Q: Most of our Claude requests feel fine, but a few crawl. How do I phrase a latency goal that targets those instead of the average case?**

Choose a percentile that describes the slow end. Latency work on a Claude API application can aim at one of three groups of requests:

- **Typical, p50:** the middle request, with half faster and half slower.
- **Slow, p90:** the slowest 1 in 10.
- **Slowest, p99:** the slowest 1 in 100.

For your complaint, p90 or p99 is the fit. Check how many tasks you can time before committing to p99, since it needs many tasks to be measured reliably. Computed from a few dozen tasks, a p99 is only a hint.